Backstage at a community theater, the stage manager types quick questions about light and sound cues into an assistant throughout a three-hour show. A reply held up by housekeeping on the chat history could mean a missed cue.

This rules out one of the Claude API's two beta kinds of compaction, the feature that replaces older turns with a summary. Compaction at a token threshold runs inside the very request that reaches the threshold, so it cannot happen in the background. Compaction on demand can: the app sends the compaction request with the `compact-2026-09-04` beta header and the top-level `compaction` parameter, keeps answering cue questions, and swaps the returned block in at the front of `messages` when it arrives. A self-built summarizer could also work in the background, in the developer's own code, at the cost of writing the call, the prompt and the history rewrite.